Worried that a newer release has switched off their model, the maintainers of a legal-history archive's research bot schedule an emergency rewrite. The bot calls the Claude API with `claude-mythos-5-1`, and a sister tool uses `claude-fable-5-1`.

Neither ID has gone away. Claude Mythos 5.1 and Claude Fable 5.1 are the previous versions of their lines, and both are still served, so the two existing tools can keep their settings.

The choice differs for the citation mapper that the archive is about to start. New work should prefer the 5.2 counterparts:

| Previous version | Preferred for new work |
|---|---|
| `claude-fable-5-1` | `claude-fable-5-2` |
| `claude-mythos-5-1` | `claude-mythos-5-2` |

Claude Mythos 5.2 is open to verified organizations only. An organization without verification builds the new tool on Claude Fable 5.2 instead.